Two siblings read about asking Claude questions based on their bank accounts. Lena lives in Ohio and subscribes to Claude Pro, while her brother Mateo lives in Madrid. They wonder which of them can use it and why Lena did not see it the day it was announced.

Anthropic's November 5, 2026 announcement said that Personal Finance in Claude would start rolling out in beta that week on the Pro, Max, and Ultra plans in the US. Lena meets both conditions, the plan and the country. Mateo is outside the US, so the announced rollout did not cover him. The wording was "starts rolling out," which marks that week as the beginning of the rollout. Lena's sign that it has reached her is Personal Finance appearing in the Claude sidebar.